Choosing the destination is the developer's job when a file made by Claude is saved from the Files API in Rust. The save overwrites its target, so reusing the file's own name as the path could replace something the program meant to keep. A path picked by the application avoids that. In the Anthropic Rust SDK, the file's ID goes to `client.files().download` and the chosen path goes to `save_to`:

```rust
client.files().download(file_id).await?.save_to(path).await?;
```